# What a personal Claude Tag channel does during an absence

A Slack channel made for one person and Claude Tag, the Claude that works in Slack, usually handles two kinds of activity. Some is scheduled: routines such as a Friday digest of open threads or a Monday sweep of unfinished commitments. The rest is on demand, when someone tags `@Claude` with a question. During time off, the owner treats these two differently.

Scheduled activity stops. When the owner asks Claude to pause the channel's scheduled posts, the pause applies to that channel's own routines, the digest and the sweep among them. Without it, those posts would accumulate with no one reading them.

On-demand activity continues, and other people become its users. A teammate who wants a project's status or its owner tags `@Claude` in the channel. The reply comes from the handoff message the owner pinned before leaving, from the channel's history, and from channel memory, the knowledge Claude accumulates in that channel across threads. For teammates to know where to ask, an owner who sets a Slack status or an out-of-office reply names the channel in it.

The return is handled by one message, which reverses the pause and requests a summary:

```text
@Claude I'm back. Turn this channel's scheduled posts back on, and post one list of what needs me first, in priority order, built from what happened here while I was away.
```

The resulting list is built from activity in that channel during the absence. It covers everything that happened there and is sorted so the most pressing items come first.